# `error.details.error_code` in Claude Tag Detach Bundle errors

`error.details.error_code` is the field of the response body that carries the specific error code of Detach Bundle, the beta Claude Tag endpoint in the Claude API that detaches a Bundle from a Slack channel or workspace. A code such as `claude_tag_writes_not_enabled` (HTTP status 403) appears there. The endpoint is not limited to its own codes, since it can also return the Claude API's general HTTP errors.